**A note to a new teammate: your first Claude Managed Agents session**

Before you open any session, you need an agent. In Managed Agents an agent is a stored, versioned object holding the `name`, `model`, `system` prompt and `tools`. You create it with `client.beta.agents.create()` and reuse it across sessions. Here is ours in the TypeScript SDK:

```ts
const agent = await client.beta.agents.create({
  name: "Coding Assistant",
  model: "claude-opus-5-6",
  system: "You are a helpful coding agent.",
  tools: [
    {
      type: "agent_toolset_20260401",
      default_config: { permission_policy: { type: "auto" } },
      configs: [
        { name: "web_fetch", enabled: false },
        { name: "web_search", enabled: false },
      ],
    },
  ],
});
```

The two `configs` entries give it the agent toolset with `web_fetch` and `web_search` switched off.

A session is a running instance of that agent inside an environment, the template from which its container is provisioned. The create call takes nine parameters, but you must supply just two: `agent` and `environment_id`. Everything else (`title`, `resources`, `initial_events`, `vault_ids`, `budget`, `async_tools`, `metadata`) is optional.

```ts
const session = await client.beta.sessions.create({
  agent: agent.id,
  environment_id: environmentId,
});
console.log(
  `https://platform.claude.com/workspaces/${workspace}/agents/sessions/${session.id}`,
);
```

Click the printed link while you develop. It opens the session UI in the Console, which saves you from parsing the event stream yourself. You have to fill in `workspace`, because the session response has no such field. The value `default` is right only when your API key belongs to the organization's Default workspace. For a key from another workspace, copy that workspace's ID from the Console URL bar, or keep it in config beside the key. A `default` link to a session in another workspace lands on a "Session not found" page.